**`results.try_next()` for Claude batch output in Rust**

`try_next()` pulls the next result line of a finished batch in the Anthropic Rust SDK. It is called on the value returned by `batches.results(&batch.id).await?`, once the batch in Claude's Message Batches API has ended. A `while let Some(line)` loop keeps going until no lines remain. Every line has two fields: `custom_id`, the caller's label for the request, and `result`, the outcome.

```rust
let mut results = batches.results(&batch.id).await?;
while let Some(line) = results.try_next().await? {
    println!("Got a result for {}", line.custom_id);
}
```